Saving an edited setting is only half the work on a running Claude Enterprise MCP tunnel stack, because the change still has to be applied afterward. Raising `gateway.drainSeconds` or adding a range to `upstream.allowed_ips` are both edits of this kind. Operators who see no steps for their own tool should know the fallback rule: unless a tab or heading names the tool, the Helm steps are the ones to follow for both `kubectl apply` and Argo CD.